**`/cold-start-interview` and the Company Profile**

`/cold-start-interview` is a command in the Claude for Legal plugins from Anthropic's `claude-for-legal` repository. Re-running it is one way to update the Company Profile, the file of company or firm facts that all of the plugins share. The command can be re-run from any plugin, so the user does not need to return to the plugin that first wrote the profile.

```
/cold-start-interview
```

The other way to update the profile is to edit the file directly.